**How to bring up Claude Code telemetry step by step**

Claude Code's OpenTelemetry export is configured with environment variables, which are set before running `claude`.

1. Start with console debugging. A 1-second export interval, given in milliseconds, shortens the wait for output:

```bash
export CLAUDE_CODE_ENABLE_TELEMETRY=1
export OTEL_METRICS_EXPORTER=console
export OTEL_METRIC_EXPORT_INTERVAL=1000
```

Reset the reduced interval for production use. The default is 60000 ms.

2. Move to a collector. To export only metrics with OTLP (the OpenTelemetry protocol) over gRPC, use these four variables:

```bash
export CLAUDE_CODE_ENABLE_TELEMETRY=1
export OTEL_METRICS_EXPORTER=otlp
export OTEL_EXPORTER_OTLP_PROTOCOL=grpc
export OTEL_EXPORTER_OTLP_ENDPOINT=http://localhost:4317
```

If events and logs are wanted without metrics, replace the second line with `export OTEL_LOGS_EXPORTER=otlp` and leave the other three unchanged.

3. Combine exporters when one destination isn't enough. `OTEL_METRICS_EXPORTER` accepts a comma-separated list, so metrics can go to the console and to OTLP together:

```bash
export CLAUDE_CODE_ENABLE_TELEMETRY=1
export OTEL_METRICS_EXPORTER=console,otlp
export OTEL_EXPORTER_OTLP_PROTOCOL=http/json
```

4. Confirm that the configuration took effect. Start a session and look in the backend for the `claude_code.session.count` metric, which Claude Code emits when a session starts. A logs-only setup is checked differently: submit a prompt and look for the `claude_code.user_prompt` event.

5. If nothing arrives, start Claude Code with `claude --debug-file <path>` and read the log at that path. Failures from the configured exporters appear as `[3P telemetry]` errors.